**Design note: offering feature design documents through an MCP server**

A team keeps one design document per product feature. A developer starting on a feature knows which document applies and writes new instructions for Claude Code each time. This note records how the team's MCP server offers the documents.

The starting point is the MCP specification, which distinguishes tools, resources, and prompts by who decides to use them. In Claude Code, calling a tool is Claude's decision, while attaching a resource (data such as a document) and sending a prompt (a saved message) are the person's. What Claude does or looks up is a tool, and what a person gives Claude is a resource or a prompt. Here the developer is giving Claude a known document, which narrows the choice to the latter two.

One test settles it: is the text the whole message? Text that is the entire message is a prompt, and text that travels with a message the person writes is a resource. The developer writes fresh instructions every time, so the design documents are resources.

That decision depends on which apps connect, since not all of them support resources and prompts. Claude Code and the Claude app support all three kinds. An app built with the Claude API that connects through the MCP connector, a beta feature that handles the connection, can currently use tools only. If the team later builds an app that reaches the server only through that connector, the server will need a tool that returns a design document.